**"Always filter" was written, yet nothing was filtered**

An instruction can be present in an Agent Skill and still be passed over by the agent using it (Claude B). The workflow section might be restructured, or the content rearranged so that rules stand out. The wording can also be hardened, turning "always filter" into "MUST filter." Any of these may come as a suggestion from Claude A, the expert instance consulted on the Skill. Applying a fix is followed by another round of comparable requests to Claude B.